Repeated tool calls from Claude, not a single one, are how you exercise the replacement containers of a Claude Enterprise MCP tunnel while two Compose projects share one Docker Compose host. A given call might be served by the old project, so continue until the new project, whose name is in `NEW`, reports `request completed` with a `200` or `202` status here:

```bash
docker compose -p "${NEW:?}" logs mcp-proxy
```

This is the test step of the no-gap change, and it passes only when no call fails.